`ListAccountRateLimitIncreaseRequests` and `CreateAccountRateLimitIncreaseRequest` are the IAM actions required to ask for more capacity from the Claude Console on Claude Platform on AWS. Together with the Admin role in the Claude Console, they allow use of **Request higher limits**, the button on the Rate limits page that covers both rate limits and the spend cap on that platform. Both actions and the role are needed.